**A research agent that didn't search, a report that ran out of room**

A research agent on Claude Fable 5.1 has a search tool available yet replies from what it remembers. Elsewhere, a lengthy report from the same model is slow to arrive and then reaches `max_tokens`. Both cases can trace back to the effort setting, which governs the intelligence, latency, and cost tradeoff. Extended thinking ahead of a long deliverable is associated with `xhigh` and `max`, while reduced use of search and retrieval tools is associated with `low`.